**Q: I assumed Pass@k was all or nothing per query. If a query has two correct chunks and I retrieve one, is that a zero?**

Not in the Python `evaluate_retrieval` function of the Claude Cookbook contextual retrieval guide (September 13, 2024). That function gives partial credit. A query's score is the number of its golden chunks (the known correct chunks) found in the top k results, divided by how many golden chunks it has, so one of two scores 0.5. The scores are then averaged across all queries and multiplied by 100:

```python
query_score = chunks_found / len(golden_contents)
total_score += query_score
# after the loop over queries:
average_score = total_score / total_queries
pass_at_n = average_score * 100
```

The function returns `pass_at_n`, `average_score` and `total_queries`. An `average_score` of 0.8715 at k=10 is reported as a Pass@10 of 87.15%.